Imagine one change that adds a new agent, points every deployment at it and deletes the old agent's block. With the Anthropic Terraform provider, applying it permanently archives those deployments even though they were repointed, and the plan doesn't show the loss. Destroying or replacing an agent archives all of its deployments, and the cause here is ordering: Terraform destroys the old agent first by default. Two separate applies avoid the problem, the first moving the deployments and the second removing the old agent.